**Admin compared with Developer on pages outside IAM checks**

The Admin role in the Claude Console for Claude Platform on AWS adds two abilities to what the Developer role has. First, among the pages that bypass IAM action checks, it can see request metadata on the **Logs** page. Second, an Admin session can change settings that sit outside IAM, for example the spend limit of the organization and the spend limit of each workspace. Both roles share the view of organization-wide usage, cost and rate limits on those pages.